**I'm about to approve the updated consent for write tools in Claude's Microsoft 365 connector. What does each new permission allow?**

Write tools let Claude send, create or update content on a member's behalf. The updated consent set includes eight permissions for them:

- `Mail.Send`: send and forward email
- `Mail.ReadWrite`: create, update and delete drafts; move and label messages
- `Calendars.ReadWrite`: create, update, delete and respond to calendar events
- `Files.ReadWrite.All`: create, update and delete files and folders in OneDrive and SharePoint, with deleted items going to the recycle bin
- `MailboxSettings.ReadWrite`: manage categories, inbox rules and automatic replies
- `ChatMessage.Send`: send a Teams chat message
- `ChannelMessage.Send`: post or reply in a Teams channel
- `Chat.Create`: start a new chat

A Microsoft Entra administrator consents to this set, and write tools must also be enabled for your organization.